**Q: Did Freedom Forever's permit email agent turn up anything the team had missed?**

It did, when the solar installer ran a backfill, meaning a run of the agent over existing emails. According to Anthropic's case study, the agent, built on Claude Agent SDK, found emails that had been sitting unprocessed for an average of three weeks. A couple dozen customers were affected, each waiting for action on permits that would let their installations proceed. The agent identified those cases and moved the projects forward. In doing so it cleared a backlog that the Freedom Forever team hadn't fully grasped.